Suppose a turn in the Claude Messages API is allowed five web searches and two of them fail. Only three remain, because failed searches count against the limit. Five is enough for a typical single-fact query, which uses 1–3 searches, but it may cut short research that compares options or covers several entities, which can take 10 or more. The per-turn allowance in this example is the `max_uses` parameter on the `web_search` tool.